A recruiting platform's agent launches a separate bulk screening job for each open role. During a hiring surge, a new job never shows up on the board, and the developer finds no trace of it among the finished jobs' results.

In Claude Managed Agents (beta), those jobs are dynamic workflow runs, and open runs have a limit, 10 by default. A start attempted at that limit is refused with `error.type` set to `max_workflow_runs_error`. That error type appears only on the `workflow_run.error` event, so searching `result.error` on `workflow_run.status_ended` events will never turn it up. The event's `workflow_run_id` is `null`, because no run was created.

To surface the problem, the developer handles `workflow_run.error` on the primary thread's stream, checks `error.type` for `max_workflow_runs_error`, and shows recruiters a notice that the job was refused at the limit of open runs.